**Putting a weather lookup and its Claude calls in one trace**

Ingrid is building a trip-planning bot. She wants each traveler's question, the Claude calls it triggers and her weather function to appear together in her monitoring tool.

With OpenTelemetry tracing on in the Claude Python SDK (beta; span names and attributes can change between versions), she decorates the function with `@beta_tool`, opens her own span, and runs the tool runner inside it. The tool runner is the helper that loops between Claude and her tools. Here `tracer` is her OpenTelemetry tracer:

```python
import json
from anthropic import beta_tool

@beta_tool
def get_weather(city: str) -> str:
    """Get the current weather for a city."""
    return json.dumps({"city": city, "temp_c": 18, "conditions": "fog"})

with tracer.start_as_current_span("weather_question"):
    runner = client.beta.messages.tool_runner(
        model="claude-sonnet-5-5",
        max_tokens=500,
        tools=[get_weather],
        messages=[{"role": "user", "content": "Weather in San Francisco? One sentence."}],
    )
    final = runner.until_done()
print("Claude:", final.content[-1].text)
```

The loop's span nests under `weather_question`, with the request spans and the tool span beneath it.